**Q: Every time opposing counsel sends a new version, the memo I circulated is out of date. How do I keep the deal team current?**

Ask Claude, in Claude Cowork, to publish the clause table from your contract review as an artifact. The deal team then has one link. To refresh it, re-run the skill or schedule it. You can also request a short note on changes at the top:

```
Publish that clause table as an artifact for the deal team. Re-run it against whatever the latest counterparty draft is in this folder, and keep a short "what changed since last turn" note at the top.
```